**`/btw` history keys and Ctrl+E in Claude Code 2.1.257**

`/btw` is Claude Code's command for side questions. Version 2.1.257 (September 1, 2026) moved its history browsing from `←`/`→` to `Shift+←`/`Shift+→`, with `[` and `]` as alternatives. These keys stepped through recent side questions and back to the live answer. The release also removed the Ctrl+E command explanation from Bash and PowerShell permission prompts.